The `env -u` prefix runs a command with a named variable removed from its environment, and `env -u ANTHROPIC_BASE_URL` matters for admin work with Anthropic's beta Terraform provider. When `ANTHROPIC_BASE_URL` names a proxy or gateway, the provider can send the `org:admin` token to that address. Every Terraform command that uses the organization-level Claude API credential should therefore start with the prefix:

```bash
env -u ANTHROPIC_BASE_URL terraform plan
env -u ANTHROPIC_BASE_URL terraform apply
```